**Interview question with a model answer: one shared client for Linked billing**

*Question.* A back end uses Linked billing in Claude Platform OAuth (a Beta Service). It checks whether customers are linked, unlinks them, and reads their usage. A colleague proposes one HTTP client with one token and a rule that retries every `503`. What would you change?

*Model answer.* One token can't serve all three tasks. The status check (`GET /v1/user_profiles/{id}`) and the unlink endpoint (`POST /v1/user_profiles/{id}/unlink`) need the app's operator service account, with a federation rule that grants `workspace:developer`. The Usage and Cost Analytics API needs an Admin API credential. The client should pick the credential per call.

The retry rule suits the status check, where `503` does call for a retry with backoff. Its other errors need a fix in the request: `400` means the beta header is missing or `oauth_app_id` isn't in the form of a client ID, and `404` means the profile doesn't exist.

Unlink needs its own path. A `503` there can leave the work half done, with only some of the customer's connections ended. Repeating the call works only within a day of the first request, and it also ends any connection the customer made in the meantime. I would keep the `connection_id` values stored before the failed call and send a revocation request for each one. That works at any time and spares a newer connection.

*What the interviewer listens for.* A strong candidate notices that `503` requires different handling on the two endpoints and that status and usage sit behind different credentials.